Both Type I and Type II is the answer when a customer of the Anthropic API or Claude for Work asks which type of SOC 2 Anthropic maintains. The two types count as a single entry, SOC 2 Type I & Type II, in Anthropic's four compliance credentials for commercial products. Consumer products such as Claude Free, Pro and Max are covered separately from that list, and so are accounts on those plans when they use Claude Code.